# Decision guide: does this cache diagnostics result call for a code change?

Cache diagnostics, stable on the Claude API and on Claude Models on Google Cloud (Anthropic managed), compares a request with the one identified by `diagnostics.previous_message_id` and helps explain prompt cache misses. Some results point at a defect in how the prompt is built, and others do not. Five cases show the range.

**You received `{"cache_miss_reason": null}`. Wait.** The comparison was still in progress when the response was serialized, something a very fast-starting response can cause. Draw no conclusion and read the next turn's result.

**You received `previous_message_not_found`. Change the diagnostics wiring.** The API holds no fingerprint (its stored record of hashes and token-count estimates) for that ID, which proves nothing about your prompt. Usually the earlier call lacked `diagnostics`, belonged to a different workspace, or is too old. Attach the object to all turns and send them close together.

**You received `unavailable`. Investigate.** The request itself went through normally. With `model`, `system` and `tools` matching, a difference in `output_format`, `output_config`, `context_management`, `thinking`, `tool_choice` or the active `anthropic-beta` headers yields this type. A very long conversation whose divergence falls beyond the comparison horizon yields it too.

**You received `model_changed`. Change the routing.** The two requests named different models, perhaps through a fallback, a router or an A/B test. Since each model has its own cache, pin the `model` value for the whole cached conversation.

**You received `tools_changed`. Change how tools are assembled.** The `tools` array gained, lost or reordered entries, or an `input_schema` was serialized non-deterministically. Resend the same tools in the same order every turn and serialize schemas deterministically, for example with sorted keys.